The instructions for a pizza-ordering bot mention a "$5 delivery fee", and after setup the agent's prompt is missing the amount. The developer had placed the multiline text inside a shell script, where the shell treated the dollar sign as a variable.

A heredoc, a block of lines that the shell feeds to a command's standard input, is a convenient way to give multiline YAML to the `ant` CLI for the Claude API. Quoting the delimiter, as in `<<'YAML'`, turns off variable expansion inside the body:

```bash
ant beta:agents create <<'YAML'
name: Ordering Agent
model: claude-opus-5-6
system: |
  You take pizza orders.
  Mention the $5 delivery fee before confirming.
tools:
  - type: agent_toolset_20260401
YAML
```

The CLI sends each of these fields as the request body. Agents are a beta resource, and the command adds the beta header itself.